Wen, a freelance illustrator, keeps one master portfolio page and places a shortcut-style symbolic link to it in each client folder. In a Cowork session running on her machine in the Claude Desktop app, she has Claude name that link as the file for an artifact, and it isn't accepted as an ordinary file.

For an artifact, Claude Code tries to confirm that the named local file is a regular file inside the session's connected folders. Several things can defeat that confirmation. The path may lie outside those folders, it may go through a symbolic link, or its spelling may be able to point at a different file than it seems to. Wen's setup hits the second case. If her session can't show an approval card for the file, Claude Code refuses to read it. A real copy placed in a connected folder solves it.